You can call a Claude Enterprise MCP tunnel working once its proxy has logged a successful response from your MCP server at the time of your test tool call. On a Docker Compose install, that proof is in the log of the proxy, `mcp-proxy`. Find the `request completed` line with the connector's hostname in `request_host`, check that its time matches the request, and confirm that `status` reads `200` or `202`.